**Does the hillclimb renderer care whether my results came from its standard run directory?**

It doesn't. The renderer, which produces `report.html`, has no opinion about the origin of its data. The adapter is the piece that reads whatever the run directory looks like, and its whole contract is one function:

```
adapter.load(path) -> dict
```

It takes a path and returns a dict that follows the hillclimb state schema (v2). The required top-level fields are `metrics`, `variants` and `examples`, and a minimal state with just those three renders fine. How the function gathers them is up to its author.